A guidebook publisher is refreshing six hundred hiking trail descriptions. The editor pictures it in stages: many checkers each take some trails, then reviewers reconcile the changes region by region. A developer has begun writing code to hand out the pieces and collect them.

Work that fans out like this, or that calls for a team of agents, suits dynamic workflows in Claude Managed Agents. In a dynamic workflow, many agents work through the job's pieces in phases, which matches the check-then-review plan.

Every agent in a run uses tokens, so the session needs a budget. The budget's amount is given in cents, meaning "500" is $5. Managed Agents is in beta and is not available on every platform. The trail descriptions have to be uploaded as files or kept in a GitHub repository that is mounted for the agents.